**Robin (Workplace): an overview**

Robin is a workplace platform. Teams use it to manage desks, rooms and hybrid office schedules, and to optimize how their workplace is planned and used. Its listing in the Claude marketplace, titled "Robin (Workplace)", connects Claude to an organization's workplace, so that a person can book desks and plan office use in plain language.

The integration has two areas. The first is desk booking, the everyday work of finding and reserving a place to sit. The second is workplace planning, which is made up of stack planning (how a building's desks divide across floors and departments) and scenario planning (draft seat assignments on a floor plan). The planning features are for workplace teams that hold Robin's planning permissions.

Within the desk-booking area, Claude can also answer reference questions about the office. It can look up office locations, floors, building hours and closed days, and it can find a person, a desk or a space by name. An employee who wants to know when a building is open, or whether it is closed on a given day, can put that question to Claude directly.

Robin's listing states whose authority Claude uses in this integration: Claude acts as the signed-in user. Its actions stay within that user's Robin permissions and within the booking policies that the organization has set. What one person can do through Claude therefore depends on what Robin allows that person to do.